**How do I see which members used a given skill? No user field in my response.**

Group the request by user. Rows from the Claude Enterprise Get Skill Usage endpoint (`GET /v1/organizations/analytics/skills`) include `user_id` only when the request contains `group_by[]=user_id`; an ungrouped call leaves the field out. The value is a tagged user identifier such as `user_...`. Grouped rows paginate through `next_page` just as ungrouped rows do, so keep reading pages until that cursor is null. The tagged id that you receive is also the form that the `user_id` dimension of `filter[]` expects if you later want to scope results to one member. The call needs an API key with the `read:analytics` scope.